# Decision guide: authenticating to the Claude API

Before calling the Claude API, for example to use Agent Skills, choose how your code will authenticate. Where the code runs is the main question.

**Are you developing on your own machine?** Sign in with `ant`, Anthropic's CLI. This is the recommended option for local development. Run `ant auth login`, and from then on both the SDK and the CLI pick up your credentials with no further setup, provided that `ANTHROPIC_API_KEY` is not set.

**Does the code run in CI, or on a server with an identity provider?** Set up Workload Identity Federation instead of a CLI sign-in.

**Do you want to use an API key?** Create a key and export it:

```bash
export ANTHROPIC_API_KEY="sk-ant-..."
```

Neither the SDK nor the `ant` CLI needs to be told about the variable, since both read it automatically. The export lasts for the current shell session only, so a new terminal won't have it.

**Are you on Windows?** You can install `ant` inside Windows Subsystem for Linux (WSL) with the curl install command. Signing in there has a consequence for where you run things: your code has to run in WSL as well in order to find that sign-in.

Mixing the first and third options deserves attention. The automatic use of signed-in credentials has one stated exception, which is a set `ANTHROPIC_API_KEY`. If you intend to rely on `ant auth login`, leave that variable unset in the shell that runs your code.